**Q: If I hook Figma up, what changes in an audit by the accessibility-review skill?**

The accessibility-review skill, part of the Design plugin in Anthropic's knowledge-work-plugins repository, gives Claude two extra instructions when a design tool connector is connected. The skill writes that connector as the placeholder `~~design tool`. First, Claude is told to inspect color values, font sizes and touch targets directly from Figma. Second, it is told to check component ARIA roles and keyboard behavior in the design spec. Both instructions depend on the design tool being connected, and they feed the skill's WCAG 2.1 AA audit.